**`/config teammateMode=in-process` for older agent team leads**

`/config teammateMode=in-process` is one of two fixes for an agent teams change that Claude Code 2.1.359 announced on January 5, 2027. Starting March 2, 2027, new split-pane teammates refuse messages from a lead that is still on a version from 2.1.323 to 2.1.347. The other fix is to restart the lead. The command is run in the lead itself:

```
/config teammateMode=in-process
```